Each service in Dario's monorepo needs different environment variables, and he uses direnv to manage them per folder in his own shell. In a Claude Code session that moves between service folders, or after he edits an environment file, he has been reloading everything by hand.

Hooks in Claude Code run when a named event fires, and version 2.1.83, released March 25, 2026, added two events aimed at this case: `CwdChanged` and `FileChanged`. They were added for reactive environment management, with direnv given as the example.

Dario can attach a hook to `CwdChanged` for changes of the current working directory and another to `FileChanged` for changes to files, and have those hooks do the refresh that he was doing manually. Both events need Claude Code 2.1.83 or later, which `claude --version` confirms.